The shopping agent in Anthropic's commerce blueprint can search the catalog and assemble the right set of items, including for multi-item requests. It remembers the customer's preferences and tailors what it suggests. Products, comparisons and the cart appear right in the conversation, not only as text. The agent also builds the cart and hands it to checkout.